**Is there structured training for MCP that goes past the basics?**

*Question:* I've built a toy server with the Model Context Protocol and want to go further. Does Anthropic have an actual course for this, or do I have to piece it together myself?

*Answer:* There is a course. Claude Academy offers one called "Model Context Protocol: Advanced Topics". It has 11 lessons, grouped into three parts. The first part is "Core MCP features", the second is "Transports and communication", and the third is "Assessment and next steps". MCP in those titles is short for Model Context Protocol, an open standard. The course outline lists the three parts in that order, so the features come first, the transport material follows, and the assessment closes the course.